**All our pictures live on a CDN. What's the workaround for counting their tokens with Claude in Python?**

Download each image and send it as base64. Claude's token counting endpoint rejects `image` blocks with a `url` source, so fetch the bytes, encode them, and embed them:

```python
import base64
import httpx2

image_url = "https://platform.claude.com/docs/images/vision-example.jpg"
image_data = base64.standard_b64encode(httpx2.get(image_url).content).decode("utf-8")

client = anthropic.Anthropic()

response = client.messages.count_tokens(
    model="claude-opus-5-6",
    messages=[
        {
            "role": "user",
            "content": [
                {
                    "type": "image",
                    "source": {
                        "type": "base64",
                        "media_type": "image/jpeg",
                        "data": image_data,
                    },
                },
                {"type": "text", "text": "Describe this image"},
            ],
        }
    ],
)
print(response.json())
```

For this sample JPEG plus the text "Describe this image", `claude-opus-5-6` reports `{ "input_tokens": 1028 }`. A `file` source is rejected too, so base64 is the form to use.